`/v1/organizations/users` is the base path for all five member operations that the Admin API offers Claude Enterprise organizations. Each one needs an Enterprise Admin API key with a matching scope:

| Request | Action | Scope |
| --- | --- | --- |
| `GET /v1/organizations/users` | List members | `read:members` |
| `GET /v1/organizations/users/{user_id}` | Fetch one member | `read:members` |
| `POST /v1/organizations/users/{user_id}` | Change a role | `write:members` |
| `DELETE /v1/organizations/users/{user_id}` | Remove a member | `write:members` |
| `POST /v1/organizations/users/{user_id}/sign_out` | Sign out everywhere (beta) | `write:members` |

Changing a role to `managed` additionally requires `write:rbac_groups`.